Routing downloads in a Claude Compliance API chat export is simplest when decided by the array an ID came from. Anything found in a message's `generated_files` array, whatever its prefix, can be sent to one family of paths for its content or metadata, because that family accepts all of them. Those are the generated-file endpoints under `/v1/compliance/apps/chats/generated-files/*`. Putting an ID of some other form in the path gives a 400 `invalid_request_error` whose message starts `Invalid claude_gen_file_id format:` and repeats the rejected value.